**Are "sticky routing" and "fallback state" two names for one thing? I've been using them interchangeably in our design notes on Claude refusals.**

They share a goal but are separate mechanisms. Both keep a conversation on the model that answered after the first Claude model declined a request. What differs is the style of fallback that each belongs to on Claude Platform:

| Way of falling back | What keeps later turns on the answering model |
| --- | --- |
| Server-side fallback | Sticky routing |
| Client-side fallback | Fallback state |

For your notes, write "sticky routing" wherever a service uses server-side fallback, and "fallback state" wherever it uses client-side fallback. A service that detects refusals and retries in its own code keeps the conversation on the second model itself.